# Decision guide: does the Zoom Meeting SDK for Linux fit the project?

The `meeting-sdk/linux` skill, part of the partner-built Zoom plugin for Claude in the repository anthropics/knowledge-work-plugins, gives enough detail to settle four questions before any code is written.

**Is the meeting already there?** If a bot has to enter an existing Zoom meeting, the skill's comparison points to the Meeting SDK for Linux. That bot is headless, meaning it has no UI, yet it shows up as a visible participant. If the aim is to host a custom video session, the Zoom Video SDK is the match: it offers an optional custom UI, and the skill describes its visibility as that of a session participant.

**Does the server qualify?** The supported operating systems are Ubuntu 22+, CentOS 8/9 and Oracle Linux 8, and the architecture is x86_64. Building calls for cmake 3.16+ and a gcc/g++ compiler with C++11 support.

**Is the meeting external?** Every bot needs the Client ID and Secret of a Zoom Meeting SDK App, created at the Zoom Marketplace (marketplace.zoom.us), along with a JWT token generated from that pair. An external meeting adds one more credential, either an OBF token or a ZAK token, obtained through the REST API.

**Will the bot do raw recording?** Raw recording is the mode in which the bot captures the audio and video data itself. For this case the skill lists a Meeting Recording Token, which it marks as optional. The token comes from the API operation `meetingLocalRecordingJoinToken`.